**Just learning about Claude Managed Agents. If my company buys Claude through a cloud provider, can the agent still have its effort dialed up or down?**

Yes on three cloud platforms, each with its own number of listed models:

- Claude Models on Google Cloud (Anthropic managed): 18 models
- Amazon Bedrock: 17 models
- Claude Platform on AWS: 15 models

Effort trades response thoroughness against token use. For Managed Agents you set `effort` on the agent's model object or in a session's model override. Without a value a default level applies, and for some models it differs from the Messages API default.

Amazon Bedrock (bedrock-runtime), Claude Models on Google Cloud (Google managed) and both Microsoft Foundry hostings list effort for the Messages API only.